A compliance attorney is about to run her first launch review and asks how far she can trust the citations in the memo. The cold-start-interview skill of the product-legal plugin, in Anthropic's claude-for-legal repository, has Claude raise this during setup and advise connecting a research tool before the first launch review.

Without a research tool, the plugin flags every citation as unverified. With one connected, it verifies citations against a current database. How she connects depends on where she works. In Cowork, she goes to Settings → Connectors. In Claude Code, she authorizes the tool when a skill prompts her.

Either way, the plugin's README describes every output as a draft for attorney review, with citations tagged by source so she knows which came from a research tool and which need checking.